**Layout of the `user` message that answers `wait`**

The answer to `wait` (async tools, Claude Messages API) is an ordinary `tool_result` block in the next `user` message, and it can't have `status: "running"`. Late results, the later `tool_result` blocks for calls that were first answered as running, share that message. Text that the user sent during the hold comes last.

```json
{ "role": "user", "content": [
  { "type": "tool_result", "tool_use_id": "toolu_02", "content": "A result arrived." },
  { "type": "tool_result", "tool_use_id": "toolu_01", "content": "1 test failed." },
  { "type": "text", "text": "Which one failed?" }
] }
```